A finance manager at a recruiting firm keeps a monthly formula that sums two report lines, Chat and Cowork, for the firm's Claude Team plan. This month the sum fell sharply even though recruiters say they're as busy with Claude as ever.

The formula is missing a third line. Members with access to the new unified Claude experience, which brings chat and Cowork into one conversation, have their usage reported under Chat and Cowork unified instead of under Chat or Cowork. As members move over, the two older lines seem to drop. When totaling spend, tokens, or messages, the manager should add Chat, Cowork, and Chat and Cowork unified together. That sum isn't right for headcount, though: the number of people comes from the overall active users count, because one person can be active in more than one product.